An inclusion proof, in the beta Access Transparency transparency log served by Anthropic's Compliance API, shows that a specific event is present at its position under a checkpoint, the signed statement of the log's size and root hash. Its companion is the consistency proof. That one shows that a later checkpoint is an append-only extension of an earlier checkpoint that the organization saved, so nothing between the two was removed or changed.